Converting a `.claude/` setup into a Claude Code plugin takes the skills, agents, or hooks already in a project's `.claude/` directory and moves them into a plugin, with no rewriting needed. A plugin is a directory that Claude Code loads as one unit. The conversion commands have to be run from the project root, the directory containing `.claude/`, since their `cp` paths are relative to it, as in:

```bash
cp -r .claude/skills my-plugin/
```

Once created, the plugin can be moved to any location.